**What should the finished workbook look like, formatting-wise?**

The professional formatting standards for Task 2 (Financial Modeling) of the initiating-coverage skill in Anthropic's anthropics/financial-services repository list six things. Color coding should be consistently blue/black/green, where blue text marks hardcoded inputs, black marks formulas and green marks links to other sheets. Headers and labels should be clear, and borders and shading proper. Key cells get named ranges, and rows are grouped so that they can be collapsed. Units must be clearly labeled, so a reader can tell $ thousands from $ millions.